Nicole Hedley, co-founder of the AI-native software development company Headstart, described how she divides work with Claude in Anthropic's case study on her company: "Claude does 90 to 97% of the code implementation so I can focus my time on architecture design & problem solving." The same case study says Headstart went all-in on Claude after the release of Claude 3.5 Sonnet.